On Friday, a mobile developer set Claude to run a single migration check on Saturday night. On Monday she opens the Code tab's list of timed jobs, and the entry is missing. Her first guess is that it was deleted or never saved, and she is about to create it again.

The entry is probably just hidden. In Claude Desktop on third-party (3P), a scheduled task is a prompt saved with a schedule, and the Code tab's **Scheduled** page leaves out a one-time task that has finished. To bring it back into view, she opens the page's sort menu and selects **Include completed**.

The **Scheduled** page and the task's own page show the status of the latest run, so once the task is listed she can see how Saturday's check went.